Samira, a freelance developer, is a day away from delivering a Claude Code plugin to a client. It seems to work, but she wants to know what to check and what to write down before handing it over.

The plugin-dev plugin's skills emphasize two lists that fit. For testing:

- Validate configurations before deployment.
- Test hooks with sample inputs.
- Use debug mode:

```bash
claude --debug
```

For documentation:

- Clear README files
- Documented environment variables
- Usage examples

The hook-development skill has utilities for the first two testing items: `validate-hook-schema.sh` validates the structure of `hooks.json`, and `test-hook.sh` takes a hook script and a sample input file. For the handover, Samira writes a README that names each environment variable the plugin uses and shows examples of using it.